**Q: I set `billing_policy.bill_to` to `"user_profile"` on a Claude API request and got a 400. I suspect the setting alone isn't enough and I have to say which customer to bill. True?**

True, if the error code is `user_profile_required`. The Claude API returns that code with HTTP status 400 when a request sets `billing_policy.bill_to` to `"user_profile"` but names no user profile. A user profile is the registration of one of your end customers, and creating it with `POST /v1/user_profiles` gives you the ID to send on requests made for them.

Name the profile to bill in the `anthropic-user-profile-id` header:

```
anthropic-user-profile-id: {user_profile_id}
```